A platform engineer at a logistics firm wants noisy shipment updates throttled separately from rare incident alerts. Her load balancer currently opens every JSON body to see what each request is about. The MCP Events extension (SEP-3415, created 2026-10-05, status Final), which lets clients subscribe to upstream events, puts that information in a header.

Over the Streamable HTTP transport, a client sending `events/poll`, `events/stream`, `events/subscribe` or `events/unsubscribe` MUST set `Mcp-Name`, the header defined by SEP-2243, to the value of `params.name`, which is the event name. The core protocol reads the same field for `tools/call` and `prompts/get`.

```http
POST /mcp HTTP/1.1
Mcp-Method: events/poll
Mcp-Name: incident.created
```

Her load balancer, or any other transport intermediary, can then route and rate-limit by event type without parsing the request body.